**Webhook handler reads `data.id`. Still the right field in the Ruby SDK?**

It is deprecated. Anthropic Ruby SDK 2.21.0, released on 2026-12-14, deprecated `data.id` on webhook events and added named resource IDs to the webhook event data. A named resource ID says in its field name which kind of resource it identifies, and `session_id` is one example.

On 2.21.0 or later, change the handler to read the named field from the event data, such as `session_id`, in place of `data.id`. The same release made a matching change to delete responses, where fields such as `skill_id` and `message_batch_id` were added and `id` was deprecated.